**Keeping history and refining prompts during a speed project**

Speeding up a Claude API app can span several sessions, so the work needs a durable record of runs. It may also need rounds of edits to the system prompt or other prompt text. The eval hill-climb loop supplies both: its saved state holds the history, and its rounds suit prompt-text changes. Order matters for the second use. The latency search, which measures model, effort and thinking together, settles model and effort first, and prompt climbing follows on that fixed setup.